A pet-adoption chat widget stores every incoming stream event in a table keyed by `id` and sorted by `processed_at`. Once live text is switched on in Claude Managed Agents, inserts begin failing on missing keys.

The new arrivals are the preview events of event deltas (beta, header `managed-agents-2026-04-01`). Unlike persisted events, `event_start` and `event_delta` have no `id` or `processed_at` of their own. The one identifier they carry belongs to the event they preview, and it shows up in three places with the same value:

- `event.id` on `event_start`
- `event_id` on every `event_delta`
- `id` on the buffered `agent.message`

The widget should keep previews out of that table and hold them in a temporary map under this shared value. It notes the `id` at `event_start`, appends each delta found under `event_id`, and swaps in the final content when the `agent.message` with that `id` arrives.